# Choosing settings to reproduce a published agentic search score

This guide covers harnesses on the Claude Messages API that aim at Claude's published BrowseComp or DeepSearchQA numbers. It draws on the Claude Cookbook's Python harness of June 25, 2026, which runs `claude-sonnet-5-5`. Compaction here means the server-side beta feature (`compact-2026-01-12`) that summarizes history once input tokens reach a trigger.

**Which model are you testing?** The harness mirrors the system-card configuration, with `effort` at `"max"` and a compaction trigger of 200,000 input tokens. For any other Claude model, take both the effort tier and the trigger from that model's own model card. Model card figures are reported at the highest effort tier of the model in question.

**Are you running BrowseComp?** The cookbook noted that the latest Claude model card at that date reported BrowseComp with compaction and a 3M total token budget. The harness uses this configuration, chosen so that compaction does meaningful work.

**Are you running DeepSearchQA?** That same model card reported DeepSearchQA without compaction. The model has a 1M-token context window, so a task with a 1M budget fits inside one window. If you run DeepSearchQA under the harness's 3M-budget settings, most questions still finish far below 1M tokens and never reach compaction.

**Should you write custom compaction instructions?** Yes, whenever compaction is on. These instructions are the summarization prompt passed in the `instructions` field of the `compact_20260112` edit. They pay off most with a low trigger, where a single question can compact repeatedly, and less at 200K. They are cheap insurance in both cases.